An astronomy club's volunteer wrote a script with the Claude API's Python SDK to draft monthly sky guides. He is logged in through the `ant` CLI and would like the script to run on that login without any edits to its code.

A profile is the `ant` CLI's saved login, and its credential can be loaded into the shell's environment:

```sh
set -a; eval "$(ant auth print-credentials --env)"; set +a
python my_script.py
```

The first line sets `ANTHROPIC_AUTH_TOKEN`, which the SDK picks up, and also `ANTHROPIC_BASE_URL` when the profile has a base URL. Because the output is bare `KEY=value` text with no `export`, `set -a` is what exports the variables so that the child Python process sees them.

Two cautions apply. The token is short-lived and isn't refreshed automatically once it sits in the variable. Also, unset `ANTHROPIC_API_KEY` first, since the key wins when both are set.